# Four assumptions that fail in Managed Agents code (Rust SDK)

Developers who are new to Claude Managed Agents, a beta feature reached through `client.beta()` in the Anthropic Rust SDK, may carry these assumptions into a first program.

**"The amount field takes dollars."** A session budget, which is the cap on a session's spending, is counted in cents. `.amount("25")` therefore falls far short of $25, and the correct value is:

```rust
let cap = BetaMonetaryAmount::builder().amount("2500").currency(BetaCurrency::Usd).build();
```

**"A cap can be attached once the session looks expensive."** Budgets cannot be added after creation. A session that started with none stays without one, so the cap, in cents, belongs in the parameters of the call that creates the session.

**"The SDK ships an approval function."** When an agent's tools use the `auto` permission policy, a tool call can pause for approval, and the program's event-streaming loop answers it by calling `approve`. The developer writes that function. Two designs are valid: it can put the question to a person, or it can apply a rule of the developer's own to the tool's name and input.

**"An unattended job should approve everything so that it never stalls."** The reverse holds. If nobody is watching the run, paused calls get a denial. A version such as this one is wrong in every deployment, attended or not:

```rust
// Never do this.
fn approve(_name: &str, _input: &serde_json::Value) -> bool {
    true
}
```

Returning `false` when no one is present leads the loop to send a `Deny` confirmation for that call.